# How to set and verify the auto mode classifier model in Claude Code

Auto mode is the Claude Code permission mode in which a classifier model reviews actions in your place. To pick that model yourself, you need Claude Code v2.1.302 or later.

**1. Set the variable.** Give `CLAUDE_CODE_AUTO_MODE_MODEL` a full model ID. Your cloud provider's own full model IDs work too. This entry in `~/.claude/settings.json` selects Claude Sonnet 4.6:

```json
{
  "env": {
    "CLAUDE_CODE_AUTO_MODE_MODEL": "claude-sonnet-4-6"
  }
}
```

**2. Start a session that writes a debug log.** Run this from your shell:

```bash
claude --permission-mode auto --debug-file classifier-debug.log
```

**3. Give the classifier something to review.** Ask Claude to run `curl https://example.com`.

**4. Search `classifier-debug.log` for `classifier_request_started`.** There are three possible results:

* If your model follows `model=`, the variable took effect.
* If another model follows `model=`, search the same log for `ignoring CLAUDE_CODE_AUTO_MODE_MODEL`. That entry gives the reason and any step to take.
* If the line is missing, run `/status` at the Claude Code prompt and read `Auto mode server`.

**5. Interpret a missing line.** `Enabled` means that the server is set to review this session's calls. `Disabled` means that the check hasn't tested your model yet. In that case, confirm that the permission mode is auto and that no permission rule matches `curl`, then repeat steps 2 through 4 with the sandbox off.